Each Monday, Oleksandr reports how many of his team's recurring agent runs fired on time, how many were retries, and how many someone started by hand. So far he has compared timestamps with the calendar.

TypeScript Agent SDK v0.3.280 or later offers `fireReason` on a `task-notification` origin. For a notification whose `subkind` is `scheduled-trigger`, it states why the notification fired, as a short lowercase token such as `scheduled`, `manual`, `retry`, `catch_up` or `api`.

Two parties can supply it. Anthropic servers set it on a cloud scheduled task's deliveries, and an application sets it when it declares a scheduled run of its own. When neither sent one, the field is absent, so his report needs a bucket for that case:

```typescript
function reason(origin: SDKMessageOrigin) {
  if (origin.kind !== "task-notification" || origin.subkind !== "scheduled-trigger") return;
  return origin.fireReason ?? "not provided";
}
```